Consider a coordinator agent that delegated to four subagents, three of which have gone `idle` while the fourth is still `running`. Claude Managed Agents (beta) reports the whole multiagent session as `running` in that situation. The rule behind it is that a single `running` thread, among all the threads in the session, determines the result, because `session.status` aggregates thread statuses.